A Java service at a warehouse robotics firm catches every exception and logs only the word "failed." Now a call telling Anthropic about the firm's Amazon S3 bucket is being refused, and the developer has nothing to go on.

The reason is in the error he is discarding. When the Admin API refuses a request for Enterprise Frontier Safeguards (EFS, in beta) customer-owned storage, the Anthropic Java SDK call fails with an error whose text carries the full response body. Inside that body, `error.details.error_code` is the field to read. A value of `organization_not_eligible`, for instance, says customer-owned storage isn't available to the organization. The Python, TypeScript, C#, Go, PHP and Ruby SDKs behave the same way. Rust is the exception: its error text lacks the body, so you call `error_code()` on the API error. The developer changes the handler to log the error's text.